Mei writes internal IT communications for a retailer. She has been asked to draft the notice employees see when the company's LLM gateway refuses a message for its content in Claude Desktop on 3P. Her first draft runs to several paragraphs, with bold headings, and testers say that it ends mid-sentence.

When the gateway answers `400` with the error code `dlp_request_denied` in `error.details.error_code`, the Claude and Code tabs show a card titled **Blocked by your organization’s policy**. The card displays the gateway's `error.message` as plain text, so Mei drops the formatting. She also has to keep the message under 1,000 characters, because the card cuts off a longer one.

Her rewrite takes two sentences: one names what can't be sent, and the other gives an address for questions, such as data-protection@example.com.